`caption-message` is the Zoom Video SDK for Web event that delivers transcription text, and an app listens for it with `client.on()`. The Zoom plugin's transcription guide lists eight payload fields. `msgId` is the message ID and `text` is the transcribed text. `userId` and `displayName` identify the speaker. `source` is either 'caption' or 'translation', `language` is a language code, `done` is true for final text and false for interim text, and `timestamp` is a Unix timestamp.

```javascript
client.on('caption-message', (payload) => {
  const {
    msgId,
    text,
    userId,
    displayName,
    source,
    language,
    done,
    timestamp,
  } = payload;
});
```